Claude Models on Google Cloud (Anthropic managed), Claude Models on Google Cloud (Google managed) and Microsoft Foundry (hosted on Anthropic) share one model list for task budgets, a Messages API beta giving Claude an advisory token allowance per agentic loop. It contains Claude Fable 5.2, Claude Mythos 5.2, Claude Fable 5.1, Claude Mythos 5.1, Claude Fable 5, Claude Mythos 5, Claude Opus 5.6, Claude Opus 5.5, Claude Opus 5, Claude Opus 4.8, Claude Opus 4.7, Claude Sonnet 5.6, Claude Sonnet 5.5 and Claude Haiku 5.5.